**How to move a C# application to Claude API version `2026-10-21`**

Each request that reaches the Claude API uses an API version. In the Anthropic C# SDK, that version follows from the SDK release you have installed: requests use whichever API version was current when the installed SDK's major version was released. Adopting a newer API version therefore means upgrading the package to a new major version.

**1. Confirm the package.** The SDK is the `Anthropic` package, listed at https://www.nuget.org/packages/Anthropic. It installs from NuGet with this command:

```bash
dotnet add package Anthropic
```

**2. Check the major version your project references.** Release 13.0.0 is the first to use API version `2026-10-21`. A project on any release before 13.0.0 is not sending its requests with that API version.

**3. Upgrade across the major boundary.** Change the project's `Anthropic` reference to 13.0.0. A newer minor release within an older major version will not get you there, since the API version goes with the major number. Anthropic's guide "Migrating to API version 2026-10-21" explains how to perform the upgrade.

**4. Exercise your calls.** After rebuilding, run the requests that your application depends on, such as calls to `client.Messages.Create`, because they now use a different API version than they did before.

The SDK's GitHub repository is https://github.com/anthropics/anthropic-sdk-csharp.